**Plugin suggestions in Claude Code cloud sessions and the desktop app**

*Q: We never set `pluginSuggestionMarketplaces`, so I told my team Claude wouldn't recommend any plugins. Someone just saw a suggestion in the desktop app. How?*

Leaving that key unset doesn't silence every suggestion. `pluginSuggestionMarketplaces` is the managed setting that names the marketplaces whose `relevance`-based suggestions Claude Code may show. There are two places where Claude can suggest plugins whether or not an administrator has set it: the conversation in a cloud session, and the Code tab of the desktop app. If your colleague was in the Code tab, that is expected behavior. Those suggestions are turned off separately, so editing or omitting `pluginSuggestionMarketplaces` won't remove them.